Claude Code Review has three review levels, Quick, Standard and Deep, which the Compliance API feed (`GET /v1/compliance/activities`) writes as "low", "medium" and "high". A repository with no level of its own takes the organization-wide level, recorded as `review_level` on `claude_code_review_config_updated`, and Standard applies when that is unset too. On a `claude_code_review_repository_updated` activity, the repository's old level is `previous_review_level` and its current one is `review_level`, which is omitted when no level is set.